**Matching a task to the GitHub plugin for Claude Code**

The GitHub plugin for Claude Code covers several kinds of GitHub work. This guide sorts common needs by the capability that serves them and gives the example prompt suggested in the plugin's Claude marketplace listing where one fits.

| If you need to | The plugin offers | Suggested prompt |
|---|---|---|
| Track or change work items | Creating and updating issues and pull requests | "List open issues assigned to me" |
| Get a pull request (PR) looked over | Code review with AI assistance | "Review the latest PR on my project" |
| Check on automation | Monitoring of GitHub Actions workflows and analysis of build failures | "Show me failed GitHub Actions runs" |
| Find projects on a topic | Repository search | "Search for repositories about machine learning" |

Three further needs are covered as well, although the listing's example prompts do not illustrate them.

**Learning an unfamiliar project.** The plugin lets you browse code, analyze commits and work out a project's structure. This applies across all the repositories that you have access to.

**Shipping a version.** Release management is one of the plugin's key capabilities, named alongside issue, pull request and workflow handling.

**Looking at security results.** The plugin provides security features, and the listing names two as examples. One is examining code scanning findings, and the other is reviewing Dependabot alerts.